**Oops: an Owner revoked the wrong certificate authority on our Claude Enterprise MCP tunnel and calls are failing. Can we just put it back?**

That depends on the key. Revoking a certificate authority (CA) makes requests fail immediately on any install that still uses it, which is what you're seeing. The failures last until an Owner adds the CA again or the engineer who runs the tunnel stack replaces it.

Adding it back is ruled out if the CA's key could be exposed. Never add such a CA again; replace it. Because there is no delay before the failures start, in a leak response the engineer first lists the CAs in use so that the Owner can compare **Certificates** with that list.